Yusuf works in a genomics lab and lets Claude run shell commands on sample files. His console displays results from Python runs but stays blank for shell commands, since it only looks for `code_execution_tool_result`.

Shell results have their own block in the Claude Messages API. For the `bash_code_execution` server tool, the response contains a `bash_code_execution_tool_result` block with a `tool_use_id` and a `content` that is either a `bash_code_execution_tool_result_error` or a `bash_code_execution_result`. The result shape holds `stdout`, `stderr`, a numeric `return_code`, and a `content` array of `bash_code_execution_output` blocks, each carrying a `file_id`.

Adding one branch to his Python console, over the parsed response `message`, fills the gap:

```python
for block in message["content"]:
    if block["type"] == "bash_code_execution_tool_result":
        c = block["content"]
        if c["type"] == "bash_code_execution_result":
            print(c["return_code"], c["stdout"], c["stderr"])
            print([o["file_id"] for o in c["content"]])
        else:
            print("error:", c["error_code"])
```